An operations director at a mining company wants office staff to hand whole tasks to an AI that can work with their files. Before proposing it, he would like to know what an experienced adopter is cautious about.

The product that fits is Claude Cowork, which gives Claude access to local files and lets it complete tasks autonomously for non-technical knowledge work. Anthropic asked Justin Spratt of Quantium, the Australian AI and data analytics company, where Cowork fits and what was holding back broader enterprise rollout. He answered: "With the increased capability of Cowork, we're carefully weighing how we balance this with our trust obligations." He named identity management as one of the major components Quantium was thinking about. That caution came from a company that had rolled Claude Enterprise out to all 1,200 of its employees, and from an executive who used Cowork himself.